Keeping credentials out of a diff, stopping edits to generated classes or a frozen package, and formatting and linting files after each edit so that drift never builds up are three build-time guardrails named in Anthropic's AI-native SDLC playbook. Skills can only advise Claude on such matters, so the playbook wants a deterministic mechanism behind them. Implementation work consists mostly of file edits and shell commands, which makes build the phase where that mechanism can fire most often. The playbook assigns this role to hooks.